To opt out of Claude Code telemetry with a switch that many other developer command-line tools also recognize, set `DO_NOT_TRACK` to `1`. The result matches `DISABLE_TELEMETRY`: telemetry stops, and so does feature-flag fetching. The two variables disagree on the value `0`. With `DISABLE_TELEMETRY`, `0` still counts as an opt-out, whereas `DO_NOT_TRACK` is parsed as an ordinary boolean and `0` keeps telemetry running.